Matching an alert to the ticket that resulted from it, or converting device and ticket history into a client-readable report, are both tasks that join endpoint data with what surrounds it. Such tasks are where the LogMeIn Resolve connector for Claude is most valuable, by the account of its own listing in the Claude marketplace on claude.com.